Foundation Building, part of the Lesson 5 exercise in Claude Academy's AI Fluency for Students course, asks learners to explore their values and boundaries. They think through their core values around learning, integrity and achievement, and their "red lines," meaning situations where they absolutely will not use AI. They also consider areas where AI support feels appropriate and beneficial, how they want others to perceive their AI use, and what kind of professional they want to become.